The Claude Enterprise Compliance API has three endpoints for local sessions, meaning sessions on users' machines:

- `GET /v1/compliance/apps/sessions/local` lists session metadata.
- `GET /v1/compliance/apps/sessions/local/{session_id}` retrieves the metadata of one session.
- `GET /v1/compliance/apps/sessions/local/{session_id}/messages` returns the transcript of one session.

Each of them requires a Compliance Access Key that holds the `read:compliance_user_data` scope. The endpoints are read-only, and a call authenticated with an Admin API key returns 403 Forbidden.